**Q: None of our alts platforms are hooked up yet. Does /alts-brief just stop?**

It still writes the brief. Under the Connector Placeholder Convention in the `/alts-brief` skill of Anthropic's Claude for Financial Advisors plugin, if the iCapital, Addepar and CAIS reads all return `NOT CONNECTED`, Claude says: "This is where I'd make a call out to [platform] to pull [client]'s alts positions once that connector is available." It offers a fallback: upload a PDF/CSV statement or export, or paste position details. Claude does not wait for that material. The position table carries one row of "— pending [source]" cells with no invented fund or figure, each flag names what it is missing, and questions for the advisor go in the close after the file exists.